Malik uses the Claude Code panel in VS Code with an MCP server for his ticket system. A ticket step kept failing with no explanation, and he spent an hour restarting the server.

Before Claude Code 2.1.333 (November 30, 2026), when an MCP server asked for input that the panel could not show, the request was declined silently. That release added a notice for the case, so Malik can see that the server asked for something.

Two other VS Code notes arrived with it. The conversation began showing a note when a fallback model answers. And when Claude writes over a file that the editor can't show, a note began appearing in both the diff tab and the permission prompt, so Malik sees it before he approves the write.